**The `lspServers` manifest key**

`lspServers` is a key in a Claude Code plugin's manifest, `.claude-plugin/plugin.json`, that declares language servers. It takes the same server map as `.lsp.json` written inline, a path to a JSON file, or an array of those. The inline form looks like this:

```json
{
  "name": "my-plugin",
  "lspServers": {
    "gopls": {
      "command": "gopls",
      "args": ["serve"],
      "extensionToLanguage": {
        ".go": "go"
      }
    }
  }
}
```

Its servers add to the ones in `.lsp.json`. When a name appears in both places, the manifest server replaces the `.lsp.json` one.